**No reference ID after "Unexpected error while invoking tool"**

The tool name, the UTC time of the failure and the connector URL are the three details to send Anthropic when Claude shows "Unexpected error while invoking tool" for your MCP (Model Context Protocol) connector. You won't find an `ofid_` reference ID to attach, since that ID accompanies connection and sign-in failures on claude.ai and this is neither. Anthropic treats this case as a tool-call failure, reported on the `anthropics/claude-ai-mcp` GitHub issue tracker.